**I set `allowedMcpServers` for our org, so Claude Code users are locked to my list now. Correct?**

Not with that setting alone. `allowedMcpServers` without `allowManagedMcpServersOnly` gives you only a "soft allowlist": Claude Code enforces it, but users can broaden it in their own settings.

To make your list binding, use the "approved catalog" pattern, which combines `allowedMcpServers` with `allowManagedMcpServersOnly: true`. You publish a list of approved MCP (Model Context Protocol) servers, users add the ones they want, and anything else is blocked.

The soft allowlist fits when you want a starting list that people may extend. The approved catalog fits when servers outside your list must not run.